An engineering manager at a game studio picked a starting model for everyone's Claude Code sessions. A week later he notices that several developers are working on other models, and he suspects the setting is broken.

It is working as designed. On a Claude Enterprise plan, for members who sign in through claude.ai or the Anthropic API, the organization default model in the admin settings decides only which model a new session starts on. Members remain free to switch afterward.

He has two further controls, and they do different jobs. Turning on the default model's override returns members to the organization's default. Narrowing the set of models they can pick at all is the job of organization model restrictions, which disable individual models server-side. Neither the default nor the restrictions apply on Amazon Bedrock, Google Cloud's Agent Platform, Microsoft Foundry, or Claude Platform on AWS.